**Q: Our company owns a mix of US copyrights, mostly recent but a few quite old. Does the ip-legal portfolio skill expect us to renew any of them?**

For the recent ones, no. According to the portfolio skill in claude-for-legal's ip-legal plugin, US copyrights in works created in 1978 or later need no maintenance.

Older works need more care. The skill says pre-1978 works may have had renewal obligations, and it flags an asset for attorney review if it pre-dates 1964, noting that such works are rarely in scope for modern portfolios. If any of your older copyrights go back before 1964, the skill's instruction is to route them to a lawyer.